An architecture practice regularly invites outside contractors into its Slack channels as guests. The office manager asks their IT contractor which Claude Tag setting covers those channels and where to see its current value.

That setting is `guest_policy`, which governs what Claude does in a channel while a Slack guest is in it. It has three options: `allow`, `channel_only` and `restrict`. As with `enabled`, `environment_id` and `model`, the nearest settings level that sets it decides, a level being a place such as the organization's Slack defaults or the workspace.

The contractor can read it through the `anthropic_beta_claude_tag_slack_workspaces` data source in the Anthropic Terraform provider (public beta), where `guest_policy` is a read-only nested attribute of each item's `settings`. Adding `include_inherited = true` shows what applies in each workspace once the organization's Slack defaults are taken into account, and `sources` names the level the value comes from.